**Keeping a closing note out of a record extracted with Claude citations**

An application asked the Claude API for `start_time` and `room` in cited "field: value" lines, and it must cope with a line like "start_time: 09:30" as well as a possible "Note: both values appear on page one". Dividing at the earliest colon keeps "09:30" whole once spaces are trimmed from name and value. The note is dropped since "Note" was not a requested field, and any line lacking a colon is ignored outright. These rules form the splitting step of the parser, applied at each line's first colon.